A fourth-grade teacher has a group that explained why a metal spoon warms in hot water well before everyone else. She would like them to build something, meet a puzzling exception, or bring in numbers, and she wants to know what each of those would actually involve.

The science reference of Anthropic's `k12-lesson-differentiation` skill, in the anthropics/k12-teacher-skills repository, defines these three kinds of above-level extension. An engineering application has students design a solution using the science concept. A counter-phenomenon or anomalous case presents a situation where the phenomenon behaves differently, which requires students to generalize. Quantification connects the qualitative explanation to a mathematical relationship, and it is reserved for grades 3 and up, so her fourth graders qualify. Any one of the three meets rule R7's requirement that an extension ask for thinking the at-level student isn't already doing.